**Reviewing a pull request that adds this Claude API federation rule for SPIRE. What should I flag?**

```json
"match": {
  "subject_prefix": "spiffe://prod.example.com/*"
}
```

Flag two separate problems. First, that `subject_prefix` matches every workload in the `prod.example.com` trust domain, so all of them map to the rule's Anthropic service account. Second, there is no `audience` matcher. Without one, the rule accepts JWT-SVIDs (SPIFFE's signed JWTs) issued for any audience, including tokens that a workload requested for an unrelated relying party.

Ask the author to narrow the subject and require an audience:

```json
"match": {
  "subject_prefix": "spiffe://prod.example.com/ns/inference/sa/worker",
  "audience": "https://api.anthropic.com"
}
```